The billing address of a Claude Console organization determines its tax jurisdiction. An organization can also record a tax or VAT ID, either during sign-up where its location allows or later on the Organization page, but the jurisdiction comes from the billing address. That address is therefore the detail to check when confirming which jurisdiction applies to the organization.